The spend-cap error body is the JSON that the Claude API returns with HTTP 429 after an organization reaches its monthly spend cap. Its `message` explains that the organization crossed the monthly usage threshold set by its API tier and gives the time access returns.

```json
{
  "type": "error",
  "error": {
    "type": "rate_limit_error",
    "message": "You have reached your API usage limits: your organization has crossed its monthly API usage threshold, set based on your organization's API tier. You will regain access on 2026-09-01 at 00:00 UTC.",
    "details": { "error_code": "enforced_spend_limit_reached" }
  },
  "request_id": "req_018EeWyXxfu5pfWkrYcMdjWG"
}
```